Subagents spawned via the Agent tool in the Claude Agent SDK cannot currently put multiple-choice clarifying questions to the user with the tool built for that purpose. A developer who hands part of a task to such a subagent should not expect those questions to come from it. The tool missing in that setting is `AskUserQuestion`.